# Briefing for authors of mods, plugins and hooks: Claude Code 2.1.339

**Mods.** The two model calls `$.model.complete` and `$.model.stream` gained messages, tools and a `from` option. With `from`, a call continues a conversation from its cached prefix. A mod's own code now runs without a JIT (a just-in-time compiler), so heavy computation takes longer.

**Plugins.** Three behaviors changed. Typing the install command now installs at user scope right away, where it used to open the details screen:

```
/plugin install <name>@<marketplace>
```

Open sessions load newly installed plugins on their own, without asking and without waiting for `/reload-plugins`. Authors who develop from a local marketplace folder will see a question before edits to a plugin loaded from it, in both default mode and accept edits mode.

**Hooks that edit tool input.** Sessions connecting to Anthropic directly or through a gateway get a new warning about what will change for these hooks once auto mode's built-in safety check ends. A related warning says that the built-in check is ending; it appears in direct or gateway sessions that don't receive the server-side check that replaces it.

**Hooks shipped through Kubernetes.** The self-hosted runner has a breaking change in how it reads config mounted read-only from a ConfigMap or Secret, so the settings, rules, hooks and `env` there should be reviewed before updating. Hook scripts in that config need this mode:

```yaml
defaultMode: 0755
```

A step that links or copies the config into sessions should add only files that are absent.